**Cleanup that survives an error in a two-toolset TypeScript agent**

If the loop throws partway through, a browser instance and a desktop instance both still need closing. With the Claude TypeScript SDK's beta browser and computer toolsets, wrap the run in `try` and call `close()` on each instance in `finally`. The run itself is `client.beta.messages.toolRunner`. Your application provides the driver classes `MyBrowser` and `MyDesktop`, along with `backend`, `display`, `urlPolicy`, `confirm` and the `messages` array.

```typescript
const browser = new MyBrowser(backend, { urlPolicy });
const desktop = new MyDesktop(display, { confirm });
try {
  const runner = client.beta.messages.toolRunner({
    model: "claude-opus-5-6",
    max_tokens: 1024,
    tools: [browser, desktop],
    messages,
    stream: true,
    runToolsEagerly: true
  });
  for await (const stream of runner) {
    console.log(await stream.finalMessage());
  }
} finally {
  await Promise.all([browser.close(), desktop.close()]);
}
```